**Setting model access with or without directory sync**

An organization owner in Claude for Government can control someone's model access and usage limits without any directory sync, because both come from the person's seat tier, which is assignable on the Users page. Acting on people by directory group is another matter. Group-specific settings, group mappings, and provisioning rules work on the groups that the agency's identity provider pushes, so using any of the three means connecting SCIM provisioning.